Shorthand at work comes in several kinds, and one glossary layout gives each kind a table under its own heading:

```markdown
## Acronyms
## Internal Terms
## Nicknames → Full Names
## Project Codenames
```

In the made-up sample entries, "ship it" is an internal term meaning deploy to production, "T" is a nickname for Todd Martinez, and "Horizon" is the codename for a new mobile app. Acronyms are listed with term, meaning and context. This four-table layout is the `memory/glossary.md` template from the memory-management skill in the productivity plugin of Anthropic's anthropics/knowledge-work-plugins repository.